**Q: Once the admin settings for Claude Cowork are configured, governance is finished, isn't it?**

Only part of it is. Some governance happens in the product, and some requires manual processes outside Claude Cowork, so plan for both. Three ongoing practices are recommended:

- Keep an allowlist of approved connectors (the links between Claude and your apps), and send new requests through your standard change management process.
- Hold quarterly curation reviews that archive stale skills and promote high-value workflows to official plugins. Champions, the enthusiastic adopters who support their peers, can drive these reviews.
- Revisit data policies and audit cadences at each rollout stage as the user base expands.